A dance studio booking app needs Claude to read class times from a calendar service that requires a token. The developer's plan is to tuck the token into a small config file beside the instructions, reasoning that it isn't in the main file.

Location inside the folder makes no difference. The folder is an Agent Skill, and API keys, tokens and passwords should never appear anywhere in Skill content, whether in `SKILL.md`, a script or another bundled file. Hardcoded credentials are a High-concern risk indicator because the secret becomes exposed in Git history and in the context window.

The token belongs in an environment variable or a secure credential store. Enterprise reviewers check Skill files for hardcoded keys, tokens and passwords before deployment, so the config file would be a finding at that step of the review checklist.